**Q: Am I right that Thomson Reuters' legal research agents are meant to check citations, rather than only find documents?**

Yes. Thomson Reuters rebuilt legal research around agents tuned for what CTO Joel Hron called "not just search and not just retrieval, but citation validation and verification." The goal is a system that helps validate citations and surfaces sources clearly, so that professionals can review, verify and apply their own judgment. In Anthropic's July 8, 2026 article, Hron also described the time difference customers report: research that "would take dozens of hours" now arrives "in a matter of minutes." That result is a starting point, which the professional then evaluates, refines and acts on.